**Q: My understanding is that Jared Sires kept doing the same account executive job at Anthropic and just built tools on the side. Is that right?**

No, his job itself changed. Anthropic's June 5, 2026 article "How one Anthropic seller rebuilt his team's workflows with Claude Code" reported that his role had changed alongside the tooling he built. As a GTM (go-to-market) Architect, Sires sat in design conversations with product engineers and helped shape new tools for Anthropic's sales team. The same article also calls him product manager of the go-to-market team, a role focused exclusively on finding problems in how Anthropic's sales organization operates and building Claude-powered solutions to fix them.